Devraj is building search over a museum's exhibit notes so that Claude can answer visitors' questions. His one helper function treats the stored notes and the visitors' questions identically, and he is thinking of prefixing each string with a home-made label. The Claude Cookbook guide "Retrieval augmented generation" (July 2, 2024) builds this kind of system in Python, with an in-memory vector database and embeddings from Voyage AI through the `voyageai` library. Its evaluation confirms that an `input_type` argument can be passed to state what kind of text the input is, either "query" or "document". Devraj can drop the prefix idea. He passes "document" as `input_type` for the exhibit notes that make up the knowledge base, and "query" for each question that a visitor types.